**The federation issuer record for an EKS cluster**

A federation issuer in Claude API Workload Identity Federation (WIF) registers the OIDC issuer that signs a workload's tokens. For Amazon EKS, set `jwks` to discovery mode, since EKS issuers expose a public JWKS endpoint:

```json
{
  "name": "prod-eks-uswest2",
  "issuer_url": "https://oidc.eks.us-west-2.amazonaws.com/id/6FA42E7BFDE8549CB...",
  "jwks": { "type": "discovery" }
}
```

Two constraints apply. The `issuer_url` has to equal the token's `iss` claim exactly, and every cluster needs its own registered issuer.